**We're retiring a feature, and I've always softened that kind of thing by tucking it near the end of the email. Wouldn't /draft-response do the same?**

It wouldn't. For bad news, a category covering a feature sunset, a delay or a can't-fix, the `/draft-response` skill in Anthropic's customer-support plugin opens its guidance with "Be direct — don't bury the news." The rest of the approach supports the customer without hiding the message. The reasoning is explained honestly, and the impact on that customer specifically is acknowledged. The draft then offers alternatives or mitigation and provides a clear path forward.